**From recap to plan, from objection to answer**

A prep sheet that only summarizes a deal leaves the rep without goals for the call. In Claude Cowork, the fix is to request actions by including "the two or three asks I should make" in the prompt. Likely objections become more useful when each arrives with a reply taken from lines that have already worked in earlier transcripts. The wording that produces those paired replies is "with our response."